**Q: I heard Anthropic's life sciences guide fits an entire AI pilot into one quarter, even for regulated work. True?**

True. Anthropic's Enterprise AI Transformation Guide for Life Sciences lays out a 90-day pilot roadmap with three phases: Days 1–30 are "Start and scaffold," Days 31–60 are "Prove," and Days 61–90 are "Scale." The guide's position is that ninety days gives an organization enough time to lay the foundation, prove value with real users and earn the mandate to scale, without compromising the rigor that regulated science demands. The first month is groundwork, the second moves the pilot into real work, and the third turns results into an expansion mandate.